**When traffic escapes a browser driver's interception**

A page that Claude visits can open a WebSocket, send requests from a service worker, or bounce through redirects, and your URL check may never be called for that traffic. Handle the service-worker case by blocking service workers, and cover the WebSocket handshake and each redirect hop with a hook able to observe them. These gaps belong to request hooks of the `context.route` kind in Playwright, which drivers for the beta browser toolset in the Anthropic Python and TypeScript SDKs can use for request interception.